Claude Enterprise user management is the part of the Admin API that handles the people in a claude.ai organization from code. It reaches members, invites, groups, the membership of each group, and custom roles, with custom roles limited to reading. Of those resources, only members and invites are shared with Claude Console (Claude Platform) organizations, which call the same endpoints. The group and custom-role endpoints exist for Claude Enterprise alone.